Neither HIPAA eligibility nor general zero data retention (ZDR) eligibility comes with the Claude Managed Agents endpoints listed for memory data handling. The ZDR side allows one carve-out, self-hosted Managed Agents under Legacy ZDR, and sessions keep their transcripts until you delete them. These terms accompany memory stores, the beta feature for cross-session agent memory, and the endpoints named as applicable are `/v1/sessions`, `/v1/environments` and `/v1/agents`.